Omar's news summarizer recorded a request as successful because the status was 200, yet the summary stopped in the middle of a paragraph.

On a streaming call to the beta Claude Messages API, an error code comes with its own HTTP status only if the API rejects the request before the stream starts. After that point the response status is already 200. A later error travels through the stream itself and has no status of its own, which is why a status check alone missed Omar's failure.

His client has to watch the stream for errors as well. To identify one, it uses `error.details.error_code` when the error has that field and falls back to `error.type` when it does not. In Python:

```python
def identify(error):
    return (error.get("details") or {}).get("error_code") or error["type"]
```